**Can Claude run by itself every morning, without me typing a prompt?**

Yes, with scheduled tasks in Claude Code Desktop, the Code tab of the Claude desktop app. A scheduled task runs Claude automatically on a recurring basis. Typical uses include:

* a daily code review every morning
* a weekly dependency audit
* a briefing that pulls from your connected tools

Connected tools are external services you link to the app, such as GitHub, Slack, and Linear. If the job is repetitive but you want to trigger it yourself, a skill fits better, because skills are reusable prompts that you invoke whenever you need them. The Code tab requires a Pro, Max, Ultra, Team, or Enterprise subscription.